`spare.claim()` in the TypeScript Agent SDK binds a spare Claude Code process, created by the alpha function `prewarm()` (SDK v0.3.282 or later), to a session and returns a query to iterate. If the claim is refused, that query first yields the error result and then throws. For this reason the `for await` loop over it belongs inside `try`/`catch`.

```typescript
const claimedQuery = spare.claim({
  prompt: "What files are here?",
  options: { cwd: "/path/to/project" },
});

try {
  for await (const message of claimedQuery) {
    console.log(message);
  }
} catch (error) {
  console.error(`Session ended with an error: ${error}`);
}
```